Code that parses the default Claude Code managed settings from the Claude API handles three fields. `settings` and `updated_at` carry the data, and `type` is a constant that never differs from `claude_code_rbac_group_default_managed_settings`. A Claude Enterprise organization receives this shape from the beta endpoint `GET /v1/organizations/claude_code/managed_settings/rbac_group_default`, and its name is `BetaClaudeCodeRBACGroupDefaultManagedSettings`.

```json
"type": "claude_code_rbac_group_default_managed_settings"
```